Marisol runs IT for a furniture retailer. The returns team wants Claude to use their ticketing service in `#returns`, and she would like that login to serve only this channel.

In Claude Tag, the page she connects from decides the reach. She opens the channel's page from the **Channels** tab at `claude.ai/admin-settings/claude-tag`, selects **Add** under **Claude's access**, and chooses **Connector**. The dialog's **Connectors** tab first lists connectors already on the **Claude's connectors** tab of **Claude's access**. Below them, under **Connect new**, are services she can connect for this place.

A credential connected from a workspace's or channel's page is added only to that place, so connecting from the `#returns` page gives her the result she wants. A credential connected from the **Slack** page, which covers every connected workspace and channel, applies everywhere.